**Worked example: making two plugins follow releases with `bump-plugin-shas`**

A marketplace maintainer runs `bump-plugin-shas`, the SHA-refresh action from anthropics/claude-plugins-community. With `tracking-config` empty, the action resolves every external entry in `marketplace.json` with `git ls-remote <url> HEAD` and compares the result with the pinned `sha`. The maintainer wants `some-plugin` and `another-plugin` to advance only on releases.

First, she commits `.github/bump-tracking.json` to the repository that calls the action:

```json
{"releases-only": ["some-plugin", "another-plugin"]}
```

In the same PR she sets the input, whose path resolves from `$GITHUB_WORKSPACE`. The two changes go together because a path that is set but missing or malformed fails the whole run.

```yaml
with:
  tracking-config: .github/bump-tracking.json
```

Suppose `some-plugin` is hosted on github.com and has releases. Its target becomes the commit that the latest published release's tag points at. The lookup uses `releases/latest`, ignores drafts and prereleases, and dereferences annotated tags. If the entry uses `path:` to select a subdirectory, the release is still that of the whole source repository.

Suppose `another-plugin` is on github.com but has published nothing. The lookup returns HTTP 404, so the pin is held quietly and recorded in the `skipped` output. The result would be the same had the upstream gone private or been renamed, because the masked 404 is indistinguishable from having no releases. A rate limit or transport error would instead cause a loud per-entry skip naming the HTTP status.

Had either plugin been hosted on GitLab or Bitbucket, it would be skipped with a warning and its pin would never advance, since `releases-only` supports github.com sources only.